**Worked example: following one team run**

Suppose the Python team from the Claude Cookbook recipe "Multi-agent teams under latency pressure and budgets" runs on its default model, `claude-fable-5-1`, with the shared clock on, and the lead agent chooses to split a comparison between two helpers.

**Spawning.** The lead calls the client-side tool `create_subagents` with both required inputs:

```json
{
  "base_instruction": "Assess one option and report its strengths and weaknesses.",
  "per_helper_instructions": ["Cover option A.", "Cover option B."]
}
```

The array may hold from one entry up to `MAX_HELPERS`, which is 4 in the recipe. The call comes back at once with the helpers' ids. Each helper is briefed with the base instruction plus its own entry and has the same task tools as the lead.

**Working.** Lead and helpers all run in the same coroutine, a tool-use loop that stamps the team clock before each Messages API call. If a helper requests several tools in one turn, those calls run concurrently.

**Waiting.** With nothing else to do, the lead calls `wait_for_message` with an empty input. It blocks until a teammate writes or a helper finishes, and the recipe's handler gives up after 90 seconds with "no messages yet (waited 90s)". Had the lead kept calling other tools, messages would have arrived appended to those results.

**Reporting.** When a helper finishes, the loop posts its final text to the lead's inbox.

**Reading back.** The loop records what each agent was shown as `[task]`, `[clock]` and `[report]` entries in the run's log. After the run, the `[clock]` entries let you confirm that the lead and both helpers saw the elapsed time.